**What is the Stytch plugin in the Claude marketplace actually for?**

The Stytch plugin provides the Stytch MCP Server, which enables AI assistants to manage a Stytch Project programmatically. Its marketplace tagline is "Manage your Stytch Project," and the listing gives Redirect URLs and Email Templates as examples of what an assistant can manage, followed by "and more." The server's tool list shows what else is covered: projects, public tokens, secrets, the password strength configuration, and the SDK configuration for both Consumer and B2B. Tool names such as `createRedirectURL` and `updateEmailTemplate` indicate the kind of action each one performs. The listing has an "Add to Claude" link for adding the plugin.